Tobias manages a product team of engineers, operations staff and designers. Each group uses a different Claude product, and he wants a daily activity summary for every person on the team without mixing up which numbers describe which tool.

The beta organization Analytics API on the Claude platform has separate per-user, per-day metric objects for this. `BetaAnalyticsCoreCodeMetrics` holds core Claude Code activity metrics for a single user on a given day, which suits his engineers. `BetaAnalyticsCoworkMetrics` holds Cowork activity metrics for a single user on a given day. `BetaAnalyticsDesignMetrics` holds Claude Design activity metrics, also for one user on one day, and fits his designers. Because all three share the same scope of one person and one day, Tobias can lay them side by side for each team member.